Counsel for a company building a reading game for elementary classrooms asks which bodies of law a pre-launch review will raise, given that the users are young and schools are the customers.

Two sector overlays in the launch-review skill of Anthropic's product-legal plugin (claude-for-legal repository) cover this. An overlay lists regimes Claude is told to surface before calibrating severity.

The children / minors overlay lists COPPA (US operators of services directed to children under 13 or with actual knowledge), CA AADC and state age-appropriate design codes, platform age ratings (ESRB, PEGI), addictive-design scrutiny (NY Safe for Kids Act, CA SB 976 and analogs) and FTC endorsement guides for kid-directed influencers.

The education overlay lists FERPA (if a school or a school-acting service provider), state student-privacy laws (NY Ed Law 2-d, IL SOPPA, CA SOPIPA + AB 1584) and COPPA if K-12 data under 13 is involved.